An admin who sees several terms cards in Anthropic's Verification Portal (portal.anthropic.com) needs just one of them to accept the terms for Enterprise Frontier Safeguards (EFS) on Claude Platform, since any other card holds separate terms. The right card's terms cover the customers' use of EFS together with the company's own, and its setup steps end by sending the admin to the Claude Console. It sits under **Programs** and is labeled **Enterprise Frontier Safeguards**.